"Voiceflow" and "Voiceflow Knowledge" are the two connectors included in the Voiceflow plugin for Claude, which is listed in the plugin marketplace on claude.com. Each connector links Claude to one address. The connector named "Voiceflow" connects to mcp.voiceflow.com, while the one named "Voiceflow Knowledge" connects to www.voiceflow.com. Both appear in the "What's included" part of the plugin's listing, ahead of its skills.